Elena supports a real-estate assistant that opens links from most of its custom tools but never from one of them, and she wants to learn whether that tool was left out on purpose. The assistant is a Managed Agents agent on Amazon Bedrock, readable through the `anthropic_beta_bedrock_agent` data source of the public-beta Anthropic Terraform provider.

She looks at the read-only exclusion list for custom tools:

```
tools.agent_toolset_20260401.configs.web_fetch.url_sources.client_tool_results.except.tools
```

It names the tools whose results do not contribute URLs that the web_fetch tool may fetch. If the tool she suspects appears there, its results are excluded.

The list has between 1 and 128 entries, each with a different name. An empty list is rejected, so an exclusion list with nothing in it is not how an agent admits every tool; "all" is used to leave out no tool's results.